`backend`, in Anthropic's `MyBrowser` example driver for the beta browser toolset, is a stand-in for code that you write: your own wrapper around a browser automation library, with Playwright as one option. The driver stores it and delegates to it, so a call like `self.backend.goto(...)` targets your wrapper rather than the Anthropic Python or TypeScript SDK. The URL policy that accompanies `MyBrowser`, a check the SDK runs for `navigate`, is likewise only an example.

```python
class MyBrowser(BetaAbstractBrowserToolset20260801):
    def __init__(self, backend, **options):
        super().__init__(**options)
        self.backend = backend
```